A contracts attorney has nearly finished answering setup questions and wonders how she will check that she was understood, and what to try first.

The cold-start-interview skill in the commercial-legal plugin of Anthropic's anthropics/claude-for-legal repository ends with a summary and proposed next steps. After writing the team practice profile, Claude is told to say: "Here's what I heard — `~/.claude/plugins/config/claude-for-legal/commercial-legal/CLAUDE.md` is written. What did I get wrong?" That question is her opening to correct mistakes in the document that the plugin's other skills read.

The skill then tells Claude to offer a test review: "Want to throw a contract at me?" A third offer is conditional. If a CLM (contract lifecycle management system) is connected, Claude is told to offer to bulk-load the renewal register.